**Checking an import and keeping the servers in your user configuration**

Praveen Mehta, a freelancer, works in WSL and hops between client repositories. He wants the MCP servers (external tool connections) from his Claude Desktop setup saved to his own Claude Code user configuration, and he wants proof that the copy worked before he relies on it.

The import command accepts a scope flag for the first part:

```bash
claude mcp add-from-claude-desktop --scope user
```

With `--scope user`, the servers he selects in the dialog go into his user configuration. For the second part, he lists what Claude Code now has configured:

```bash
claude mcp list
```

If the servers he picked show up in that output, the import succeeded. The import itself runs only on macOS and WSL, so Praveen's setup qualifies.